**Q: Is there a hook for changing or hiding what the assistant says before the user sees it on screen? The hooks I've found so far deal with tools and session start.**

The `MessageDisplay` hook event does that. Version 0.3.152 of the Claude Agent SDK for TypeScript added it, and it lets a hook act on assistant message text as the text is displayed. A `MessageDisplay` hook can transform the text or hide it.

It differs from `PostToolUse`, whose `updatedToolOutput` field replaces a tool's output. `MessageDisplay` is concerned with the assistant's own message text at display time, and it requires version 0.3.152 or later of the TypeScript SDK.